# Architecture decision record: one model or a team for a market-research agent

**Status:** accepted, pending tests on our own queries.

**Context.** Our agent on the Claude API fills comparison tables from the web while an analyst waits. We considered two designs. One is Claude Fable 5 working alone. The other is an orchestrator, meaning Claude Fable 5 delegating to a Claude Sonnet 5 worker.

**Decision.** Start with Claude Fable 5 alone, with effort (the setting that trades cost for intelligence) at `low`.

**Evidence for.**

- DeepWideSearch resembles our work: 220 questions in 15 domains, each requiring many rows to be collected through multi-hop retrieval. In Anthropic's measurement, Claude Fable 5 at `low` matched an orchestrator with a Claude Sonnet 5 worker and cost 29% less.
- Waiting time falls too. Over 3 runs per configuration, Claude Fable 5 took 4.5 minutes per DeepWideSearch problem at `low`, down from 7.9 minutes at its default.
- On the full, harder BrowseComp set, a browsing benchmark, Claude Fable 5 alone reached the accuracy of the orchestrator configuration measured there at 22% to 30% lower cost.

**Evidence against.** A single model can have an expensive tail on routine problems. In Anthropic's comparison on 10 selected BrowseComp problems, Claude Fable 5 alone answered correctly in 68 of 70 runs, yet its priciest run cost $84 USD and produced a wrong answer. Among 50 runs of a Claude Fable 5 orchestrator with one Claude Sonnet 5 worker, the maximum was $42 USD, within a measurement band of about 20%. Those problems were selected so that every delegated run was right, so the delegated accuracy there is not an independent result.

**Revisit when** our logs show routine queries with a long cost tail.